After a big refactor, a game studio's tools programmer realizes nobody has touched the project's guidance for Claude in months. She wants to know how staleness is judged. The claude-md-improver skill, in the CLAUDE.md Management plugin, scores it under Currency, which asks whether CLAUDE.md reflects the codebase as it stands now. The full 15 points require that commands work as documented, file references are accurate and the tech stack listed is current. Mostly current content with minor staleness earns 10, several outdated references earn 5, and a severely outdated file earns 0. She can trigger the skill with:

```
"check if my CLAUDE.md is up to date"
```

and then fix renamed paths, broken commands and old versions.